**Q: When did Anthropic start connecting Claude to outside security tools, and what was the point?**

On May 21, 2026, Anthropic introduced 28 integrations between Claude and security and compliance tools. The announcement, titled "Claude now works with more security and compliance tools," concerned two products: Claude Enterprise and the Claude Platform. Its stated purpose was to let IT and security teams govern Claude across its platform and suite of products the same way they govern other applications in their stack. All 28 integrations were powered by the Claude Compliance API, which gives enterprise security and compliance teams programmatic access to conversation content and activity events.